**Troubleshooting: a mounted directory is empty after a Docker Compose upgrade (self-hosted Claude Managed Agents)**

*Who sees this.* Operators who upgraded from release 0.15.0 or earlier on Docker Compose and had added their own Compose files or mounts.

*Symptom.* The server can't find a file that you mounted, or the mount point exists but holds nothing.

*Cause 1: old paths left in place.* The new release stores its Compose files one directory deeper, in `compose`, and reads from different locations inside its containers. Check the new `.env`, `compose.config.yaml` and Compose files for four leftovers:

- A relative path such as `./bin` in your own Compose files, which must now be `../bin`
- The service name `cma-onprem` in your own Compose files, which must be `cma-server`
- The container path `/etc/cma-onprem/`, which must be `/etc/cma-server/`
- The container path `/run/cma-onprem/`, which must be `/run/cma-server/`

*Cause 2: too much was renamed.* A `volumes:` entry has the host path before the first colon and the container path after it. A blanket search and replace rewrites both, and Docker then mounts an empty directory.

```yaml
# Old
- /etc/cma-onprem/certs:/etc/cma-onprem/certs
# Wrong: the host path was renamed
- /etc/cma-server/certs:/etc/cma-server/certs
# Right: only the container path changes
- /etc/cma-onprem/certs:/etc/cma-server/certs
```

Restore the left side to the directory's real name on the host.

*If you roll back instead.* Commands against the old release need that release's vocabulary. On 0.15.0 or earlier, address the Compose service as `cma-onprem`, because `cma-server` is the later name. On 0.14.0 or earlier, the `cma-server-admin` command is called `cma-onprem-admin`.